**Decision guide: do you need to redeem fallback credit yourself?**

Fallback credit is a beta Claude API feature that makes it cheaper to retry a refused request on a different model, using a token returned with the refusal. Several other features deliver the same saving, so work through these questions before writing redemption code.

**Is the work running on Managed Agents?** Fallback credit is not offered there. It exists only on the Messages API. A refused turn in Managed Agents is handled through the separate refusals and fallback approach.

**Do your requests use Resumable Messages?** Then retry on the other model with the resumption token. It provides the same credit, so it takes the place of the fallback credit token.

**Can you do without custom retry logic?** Pick server-side fallback or client-side fallback. Each of them applies the credit on your behalf.

**None of the above?** Redeeming the token directly fits these situations:

- Your code performs its own retry when a request is refused.
- Your requests cache long system prompts or long conversations.
- You would like the second model to pick up a partial answer where it stopped, not begin again.

| Situation | What to use |
|---|---|
| Managed Agents | Refusals and fallback handling for the refused turn |
| Messages API with Resumable Messages | The resumption token |
| Messages API, no custom logic needed | Server-side or client-side fallback |
| Messages API, your own retry code | The fallback credit token, with the `fallback-credit-2026-07-01` beta |